The dcf-model skill in Anthropic's financial-services repository has Claude build three separate scenario blocks in a Discounted Cash Flow model: Bear, Base and Bull. Within each block, the assumptions run horizontally across the projection years. An IF formula keyed to a selector cell picks the active case:

```
=IF($B$6=1,[Bear cell],IF($B$6=2,[Base cell],[Bull cell]))
```

The skill also tells Claude to verify that these formulas reference the correct cells in each scenario block.